**Finding more information on how Anthropic handles privacy**

A person who wants further detail on Anthropic's privacy practices has a specific place to look: Anthropic's Privacy Center. Suppose a Claude user searches the Claude Help Center for privacy information and opens the short article on where to learn more. That article does not describe the practices itself. It gives a brief statement about respecting privacy and then sends the reader to the Privacy Center, the destination Anthropic names for this topic.